A client phones to ask whether he needs to set money aside for his private equity funds over the coming months. His advisor wants real dates and real balances before she answers.

When Addepar is connected, the `alts-brief` skill in Anthropic's Claude for Financial Advisors plugin uses it for upcoming capital activity. The read returns future-dated capital calls, which are a fund's requests for committed money, listed by fund and date. The household's cash balances come back alongside them, so coverage is assessed against real cash rather than an estimate. These results feed the flags in Step 4 of the brief.

One limit applies: this Addepar read is forward-looking only and does not return calls that already happened. Recent calls are covered by a separate Addepar item, private-fund cash movements.